Two engineers on a Claude API project ask for reading material. The first wants to be led through building with Claude in successive steps, so the fit is the set of lessons at https://academy.claude.com/courses, known as the Claude Courses. The second is building a common use case for production and wants it treated in depth, which is the job of the Claude use case guides.